**Newbie here. Does `"default"` for Claude's server-side fallback mean there's always a backup model waiting?**

Not always. Server-side fallback retries a refused Claude API request on another model, and setting it to `"default"` uses default routing to supply that model. Some refusal categories have no recommended model under default routing, so a refusal in one of those categories can still be returned to you.

Your code therefore needs to check `stop_reason` for `refusal` even with `"default"` set. Logging `stop_details.category` shows which category each refusal fell under. You can retry on another model yourself if the category allows it, and Anthropic's server-side fallback troubleshooting guide has the next step for this case.